A school's design lab has a row of aging Macs, and Rosalind, who looks after them, is planning to roll out the newest Claude Desktop over the break. Some machines haven't had an operating system upgrade in a long while, and she wants to know which of them can take the app.

The cutoff came with Claude Desktop v1.49585.0 (2026-09-08). That release updated the app runtime to Electron 44 (Chromium 152), and it made macOS 13 Ventura or later a requirement. Rosalind should check each Mac's macOS version before she deploys. Machines on Ventura or newer met the requirement set by that release. Any Mac on an older macOS has to be upgraded to at least macOS 13 before it can run v1.49585.0.